**Artifacts look a bit different since I enabled file creation in Claude. Why?**

The way they get built has changed. Code execution and file creation gives Claude a private, sandboxed computing environment where it writes and runs code, and with file creation on, Claude uses that environment to create artifacts as well. As a result, the artifact experience may look slightly different from the one you were used to.

You can still make the usual kinds of artifacts, including HTML or React apps, markdown documents, mermaid diagrams and SVGs. If a difference seems like an actual problem, report it with the thumbs up/down functionality while chatting with Claude.